Chloe maintains two third-party (3P) Claude Desktop configurations: one connects straight to Amazon Bedrock, and the other goes through the company's gateway. While trimming them, she asks whether the line that lets Claude Code look up its tools, `toolSearchEnabled`, is still needed.

The answer differs for each file. Claude Desktop v1.49585.0 (2026-09-08) stopped suppressing Claude Code's experimental features on Claude API, Google Vertex AI, Amazon Bedrock, and Bedrock Mantle deployments that set no custom base URL. Tool search became on by default there (on Vertex AI, with Claude 4.5 and newer models), and `toolSearchEnabled` was no longer needed to turn it on. Chloe can drop the key from the Bedrock file if it sets no custom base URL. Gateway and Foundry deployments, and those providers behind a custom base URL, were unchanged, so she leaves the gateway file alone.